**Workday Developer Agent for Claude: what it is and how work is divided**

Workday Developer Agent for Claude is a plugin listed in the Claude plugin marketplace. It lets developers use Workday Developer Agent from the Claude Code command-line interface (CLI) to build Workday Extend apps. Workday Developer Agent, often shortened to Developer Agent, is Workday's purpose-built agent for developing Extend apps, and the plugin is the link between that agent and Claude Code.

The arrangement rests on delegation. A developer has an Extend project open in VS Code or Cursor and asks Claude to create, scaffold, edit or fix an Extend app in it. Claude hands that task to the Developer Agent, and the Developer Agent does the file work.

Three parties take part, each with its own role:

- **Claude, in Claude Code,** receives the request, passes it on, and afterwards summarizes what changed.
- **The Developer Agent** carries out the work on the files. It runs in the Developer Agent panel of the developer's IDE, meaning VS Code or Cursor.
- **The developer** sees the live session in that panel and approves or rejects every gated edit, that is, each edit that is held for the developer's decision.

A single task therefore spans two places. The request begins in the Claude Code CLI, the session and the approval decisions happen in the IDE's Developer Agent panel, and Claude's summary of the changes comes last.